**Two-line answer, huge `output_tokens`. Bug?**

*Claude API. Short reply, big output count. Where did the tokens go, and how do I know it even thought?*

Probably not a bug. Read `usage.output_tokens_details.thinking_tokens`, which reports the share of output tokens that went to thinking. The output count covers the full thinking, while the response shows you a summary of it or nothing at all, so the number can be higher than the text you see. That field helps with your second question too: to tell whether Claude thought, check it and look for `thinking` blocks in `content`. Thinking is billed as output, and lowering effort is the way to bring that cost down.